**`session_id` and repeated new sessions**

`session_id` is the only state in the Claude Managed Agents TypeScript MCP server quickstart (anthropics/claude-quickstarts, `managed-agents/mcp-server-typescript`). The `create_session` tool returns it, the server itself is stateless, and the frontend Claude, meaning the Claude that the user types to, passes it to every later call. If every turn starts a new session, the frontend isn't threading `session_id` between calls. The quickstart's fix is to tighten the Project instructions that tell the frontend how to relay messages.